Sometimes code should fetch Claude API list results one page at a time instead of iterating over everything automatically. In the Anthropic TypeScript SDK, start by awaiting the list call to obtain the first page. Its items live in the `data` property. To continue, test for more results with `page.hasNextPage()` and load them with `page.getNextPage()`.

```typescript
let page = await client.messages.batches.list({ limit: 20 });
console.log(page.data);

while (page.hasNextPage()) {
  page = await page.getNextPage();
  console.log(page.data);
}
```